An account manager at a company that resells Claude access knows that a logistics client applied to Anthropic's enterprise program, yet her overview table is blank in that column for every client.

The table is built from the Claude API's list of user profiles, the records of the entities her platform serves. A profile's standing in Enterprise Frontier Safeguards is in `programs.efs`, and a list does not report this program: it reads `null` there for every profile. The profile has to be retrieved to read it.

A retrieved profile can also show `null`. `programs.efs` is `null` unless the platform's attestation for the program is in place on that profile, or the entity it represents has applied to the program. For the client that applied, retrieval shows the standing. The `programs` field is absent under `user-profiles-2026-09-04` and earlier beta headers.